An OpenTelemetry Collector can act as the endpoint of a Claude API OpenTelemetry destination, but its default port doesn't fit. Its OTLP/HTTP receiver listens on port 4318 by default, whereas a destination must be an OTLP/HTTP endpoint that accepts protobuf encoding at an HTTPS URL on port 443. There are two fixes: configure the receiver to accept HTTPS on port 443, or put a load balancer or reverse proxy in front of it.